The owner of a small fabrication shop is asking outside vendors to price a molded cover. Beyond the drawing and quantities, he wants the request to settle business questions up front, such as who pays for shipping and who keeps the mold.

Step 5 of the `supplier-quote-request` skill, part of Anthropic's Claude for Manufacturing plugin, attaches commercial terms to the request-for-quote (RFQ) package. Claude takes them from the plant's configured standard, and they cover five areas: payment, freight, packaging, liability and tooling ownership. Freight addresses his shipping question and tooling ownership addresses the mold. The standard clauses and terms live under `## Plant context`, captured when the plugin's `onboarding` skill set the plant up, along with a Microsoft 365 template. The terms follow the quality clause list in the package and come before the response schedule and bid format.